**Q: I ran `claude agents` in a repo I just cloned and got a trust prompt instead of the session list. Bug?**

That's expected. When you haven't yet accepted the workspace trust dialog for a directory, Claude Code shows it before opening agent view, the research preview screen for background sessions. It's the same dialog you'd see from running plain `claude` there.

Your answer decides what happens next. Accepting saves trust for that workspace, and Claude Code continues into agent view. Declining makes Claude Code exit, and agent view never opens. If you accepted the dialog for that directory earlier, this step doesn't apply.